An administrator who expects to approve each new tool before it lands on a laptop will miss much of what runs there. Users add editor extensions on their own initiative, and the safe assumption is that they treat local servers for the Model Context Protocol (MCP) with the same habit. Anyone managing local MCP servers across an organization should start from the premise that installation happens before, or entirely without, a conversation with IT or security.